Two trials sit side by side on Lucia's desk. One reports that a supplement improved symptoms, and the other reports the reverse. Lucia, a medical writer drafting a review, has reread both and still cannot say which to trust or how to describe the disagreement.

Claude helps with conflicting sources during a literature review in two ways. It can analyze why the papers contradict each other, and it can search for additional sources that might explain or resolve the discrepancy. With PubMed connected, Claude can search the full database for those papers. Lucia fills in her finding and sends a follow-up prompt like this:

```
Paper A claims [finding] while Paper B claims the opposite. Analyze why they contradict and search for other papers that might resolve or explain this contradiction.
```